**SAP Fiori MCP Server: tools**

The SAP Fiori MCP Server connector for Claude, which generates and adapts SAP Fiori elements applications with AI coding assistants, provides nine tools. Its Claude marketplace listing gives them in this order:

```
search_docs
list_fiori_apps
list_sap_systems
download_odata_service_metadata
generate_fiori_app_odata
generate_fiori_app_cap
list_functionality
get_functionality_details
execute_functionality
```

Three of the names begin with `list_` and two begin with `generate_fiori_app_`. The other four are `search_docs`, `download_odata_service_metadata`, `get_functionality_details` and `execute_functionality`.